**Annotated script: one member's override through a project**

This Python SDK script follows a per-user override, a spend limit that applies to a single member of a Claude Enterprise organization, through the Spend Limits API. All three calls need an Enterprise Admin API key with `write:spend_limits`.

```python
import anthropic

client = anthropic.Anthropic()
limits = client.beta.organization.spend_limits
member = {"type": "user", "user_id": "user_01AbCdEfGh"}

first = limits.set(scope=member, amount="60000")    # (1)
second = limits.set(scope=member, amount="90000")   # (2)
print(second.id, second.amount)                     # (3)
limits.delete(second.id)                            # (4)
```

**(1) Project kickoff.** `set` calls `POST /v1/organizations/spend_limits`. The `scope` names one user, and `"user"` is the only scope type the endpoint accepts. The `amount` is a string in minor units of the billing currency, so `"60000"` is $600.00 in a USD organization.

**(2) The workload grows.** No cleanup is needed before raising the cap to $900.00. The endpoint is an upsert keyed on `(scope, period)`: because this user already has a limit for the period, the second call overwrites it in place and no second override appears.

**(3) Reading the result.** Each `set` returns a `spend_limit` object. Besides `id` and `amount`, it holds `scope`, `currency` (such as `"USD"`), `period`, and the timestamps `created_at` and `updated_at`. In Anthropic's example, which likewise passes only `scope` and `amount`, `period` comes back as `"monthly"`.

**(4) Project end.** `delete` calls `DELETE /v1/organizations/spend_limits/{spend_limit_id}` and takes the override's spend limit ID, here the `id` from the latest response, not the user's ID. With the override gone, the member falls back to whichever seat-tier, group or organization default they inherit.